**Q: I'm putting together a cost estimate for my first Claude API project, and I keep hearing that batching and caching change the bill. I know Claude Sonnet 5 is $2 in and $10 out per million tokens, but is there one place that lists everything?**

Yes, the Claude Platform Pricing page holds the full price list, including batch discounts and prompt caching rates:

https://platform.claude.com/docs/en/about-claude/pricing

Your two figures are Claude Sonnet 5's base prices per million tokens (MTok). Batch API requests get a 50% discount on input and output. Prompt caching has separate rates for writing to the cache and reading from it: on Claude Sonnet 5, a 5m cache write costs $2.50 / MTok, a 1h cache write costs $4 / MTok, and a cache read costs $0.20 / MTok. Cache read pricing differs by model, so look up each model on the Pricing page.